**We've got a Slack channel shared with an outside partner, and I made a cut-down credential for Claude Tag to use there. How do I stop that credential from showing up in other channels?**

Give it a bundle of its own. In Claude Tag, a credential in a new bundle starts off everywhere until an admin chooses where the bundle applies. Put the narrowed credential in that dedicated bundle, then add only the shared or external channel under the bundle's **Where it applies** setting. The credential is then unavailable everywhere else. Managing bundles requires the Owner role or the Claude Tag Admin permission in your Claude organization, and you work with them in Organization settings > Claude Tag, under **Claude's access**.